`/claude-api`, followed by a plain-language instruction, lets Claude Code handle a model migration. The instruction below asks it to move a project's code to the latest Claude Opus model. It is entered in Claude Code, and it is useful for projects that call Claude in Amazon Bedrock on the `bedrock-mantle` endpoint with an older model.

```text
/claude-api migrate this project to the latest Claude Opus model
```